**Aren't `"only"` and `"except"` just two ways of writing the same web fetch filter?**

They can match today and drift apart later. In the `url_sources` parameter of Claude's web fetch tool, these filters decide which tools' results may supply fetchable URLs. Say you have two client tools, `find_order` and `run_code`. An `"only"` filter naming `find_order` and an `"except"` filter naming `run_code` behave identically. Now add a third tool to `tools`. Under `"except"`, its results count as a URL source straight away, since nothing excludes it. Under `"only"`, they don't count, because the new tool isn't listed. That makes `"only"` the stricter option for a toolset that keeps growing.